# How to Set Up and Run launch-watcher

Launch-watcher is an agent in the Product Counsel Plugin (`product-legal`) of Anthropic's claude-for-legal repository that flags upcoming launches likely to need legal review. These steps cover what it needs in order to run each day.

**1. Check the tools it expects.** The agent file's frontmatter contains these settings:

```
model: sonnet
tools: ["Read", "Write", "mcp__jira__*", "mcp__linear__*", "mcp__*__slack_send_message"]
```

The `mcp__` entries are tools supplied by MCP (Model Context Protocol) servers for Jira, Linear and Slack.

**2. Have the plugin configuration in place.** The agent's first step is to read `~/.claude/plugins/config/claude-for-legal/product-legal/CLAUDE.md`, which tells it where the launch tracker is, which channel to use for escalation, and what the calibration table says. That table records what the company's launch reviews tend to block. Next it queries the tracker for tickets with a target date no more than 30 days away.

**3. Choose a delivery path.** Posting the digest to Slack requires a Slack MCP server configured in your environment. Without one, the agent is told to write the digest to a file, for example `launch-radar-[date].md`. The filtering logic is independent of the delivery path, so the same tickets are selected either way.

**4. Create the daily reminder.** Launch-watcher is meant to run daily, but its file states that Claude Code agents do not self-schedule. Set a morning reminder yourself, in the form of a calendar block, a cron job or a team ritual.

**5. Invoke it.** Apart from a scheduled run, the listed trigger phrases are "what launches are coming", "what should I know about" and "launch radar". A run pulls the tickets with launch dates in the next 30 days.